**Q:** Policy JSON is written. One-liner to make the KMS key for Claude Platform on AWS?

**A:** Save the policy as `key-policy.json` and run this AWS CLI command:

```bash
aws kms create-key --region <REGION> --description "Anthropic CMEK" --key-usage ENCRYPT_DECRYPT --policy file://key-policy.json
```

CMEK stands for customer-managed encryption keys, the feature that attaches your own AWS KMS key to a Claude Platform on AWS workspace. Swap `<REGION>` for the key's region, which has to be the workspace's region, and create the key in the AWS account that hosts your organization. The `--policy` flag applies the key policy from the file at creation. From the output, copy `KeyMetadata.Arn`, because whoever adds the key in the Claude Console needs that ARN.